**So I've got two Zoom Rivet modules running together. One behaves perfectly and the other does nothing, with no error at all. How do I even begin tracking that down?**

That pattern, one module working while another silently fails, is what the Zoom plugin's "Rivet Common Issues" guide calls a multi-module runtime conflict. The guide, found in the `rivet-sdk` skill in Anthropic's knowledge-work-plugins repository, gives three checks. Make sure every module uses a unique port. Make sure your event subscriptions target the correct module endpoint, so each module's events go to that module. And make sure environment variables are not accidentally shared with the wrong module.